A dispatcher tool for a plumbing company crashes occasionally with a missing-key error. The handler always reads the shell command from Claude's request, yet some requests arrive with no command in them at all.

Claude can set two input fields when it calls the bash tool (`bash_20250124`) on Claude Platform. The `command` field holds the bash command to run and is required unless `restart` is used. The `restart` field is optional, and a value of `true` asks for the bash session to be restarted. The two inputs look like this:

```json
{
  "command": "ls -la *.py"
}
```

```json
{
  "restart": true
}
```

The dispatcher's handler should check for `restart` first and read `command` only when no restart was requested.